The LOIS connector for Claude runs everything as the signed-in user. As a result, it reaches only the matters and documents that this user can already access in Filevine. LOIS is Filevine's legal AI assistant, and the connector answers questions about the documents in one Filevine matter from inside Claude, within the limits of that user's existing access.